When a Claude user wants academic sources and citations instead of web pages, the Claude marketplace lists a plugin intended for that situation. Its listing puts the collection at over 280 million scholarly papers, made up of preprints, conference papers and peer-reviewed journal articles. The fields it names are the humanities, social sciences, physics, computer science, engineering, chemistry, biology and medicine. The plugin that opens these papers to Claude is SciSpace.